**Turning away a replayed request**

A signed request that is sent again later still has a matching signature, so an AI security server for Inference hooks (Claude Enterprise only) also checks the signing time. More than 5 minutes of difference from the server's clock, past or future, means the request was replayed or the clocks disagree, and it gets rejected. A Python verifier does this with the line below, and it also returns `False` if `int()` cannot read the value:

```python
if abs(time.time() - int(timestamp)) > 300: return False
```

Here `timestamp` is the `webhook-timestamp` header, a decimal string of Unix seconds.